**Q: Java SDK: my logs need the folder where each memory store lands in the sandbox. Is it named after the store ID?**

It comes from the display name, not the ID. Claude Managed Agents (memory stores are in beta) lowercases the name and collapses every run of non-alphanumeric characters into one hyphen, then mounts the result under `/mnt/memory/`. A store named "Demo Memory" ends up at `/mnt/memory/demo-memory/`.

Don't reproduce that slug logic in your code. The session's memory-store resource reports the exact path, and in Java the field is `mountPath`. PHP uses `mountPath` as well, C# and Go use `MountPath`, and the underlying name is `mount_path`. On Amazon Bedrock the agent uses service-run memory tools instead of a mounted directory.